"end_turn" is one of the stop reasons that Claude returns on Amazon Bedrock, and it means that the model finished generating its response. Stop reasons arrive with every response and describe why generation ended; Python code reads them as `response["stopReason"]`. With "end_turn", Claude has stopped naturally rather than to request a tool, so a tool use loop can exit.